The `phone:master` scope, one of Zoom's classic OAuth scopes, grants both reading and writing on the Zoom Phone data of sub accounts. Its read operations are the Get, List and Download APIs, for example Get a user's profile. Its write operations are the Add, Create, Update, Assign and Delete APIs, among them Update a user's profile settings and Delete a phone number. This coverage is recorded in `classic-scopes.md`, part of the Zoom plugin in Anthropic's knowledge-work-plugins repository.